Each save of a floor layout in Anthropic's claude-for-manufacturing plugin adds 1 to a counter that starts at 1, and a layout lacking the line is treated as version 1. That counter is the `Layout version` header line. A second integer tells the consumer which contract shape it is reading: its value is 2, and when it is missing the consumer assumes version 1 and applies the *Missing behavior* defaults of `floor-layout.md`. This second header line is `Contract version`.